A game studio's developer is scoping an oversight panel for the studio's character-dialogue service and needs to know what data it can show. The studio's Claude Console organization is linked under a Claude Enterprise parent and has Enterprise Frontier Safeguards, but the parent's Compliance API is still off.

In that state, only four groups of Compliance API endpoints respond:

| Feature | Endpoints |
| --- | --- |
| Activity Feed, Access Transparency events included | `GET /v1/compliance/activities` |
| Transparency log | Those under `/v1/compliance/transparency_log/` |
| Safety Cases and Safety Notices | Those under `/v1/compliance/review/cases` and `/v1/compliance/review/notices` |
| Flagged messages | `GET /v1/compliance/review/items/{item_id}` |

Each call also needs a credential restricted to the studio's own organization. A Console Admin API key created after the studio accepted the terms has that restriction. Reading a flagged message takes an access token instead of a key. The panel should be designed around these four features, since all remaining endpoints return errors.